The risk matrix in the risk-assessment skill of Anthropic's Operations plugin assigns a risk level to each pairing of likelihood and impact. Read by likelihood, the levels are:

- High likelihood: Medium at low impact, High at medium impact, Critical at high impact.
- Medium likelihood: Low at low impact, Medium at medium impact, High at high impact.
- Low likelihood: Low at low impact, Low at medium impact, Medium at high impact.